Producing 400 compensation memos once cost a top-tier (AmLaw 100) law firm 2–3 days each month. Staff worked with Excel macros and individual PDFs, dropped files by hand into secure SharePoint folders, and ran a two-person verification check. Anthropic's case study reports that the process became an overnight run needing zero manual intervention, with Claude handling both generation and distribution end-to-end through the Athena Intelligence platform.